A legal-intake chatbot built on the Claude API has an operations lead who keeps a spreadsheet of when each conversation should age out of Anthropic's retention. She asks whether anything could be kept longer without her team finding out.

Access Transparency answers this. It is a feature for eligible customers that records human access by Anthropic personnel to an organization's covered data. In rare cases Anthropic preserves specific content beyond the standard retention window, for example when a safety review confirms severely harmful content that must be retained for an ongoing investigation. That preservation is itself logged and visible to the customer: an event with type `cmek_preserve` is written to the organization's Compliance API Activity Feed. With Access Transparency enabled, her team can read the feed for `cmek_preserve` activities and use them to mark the exceptions in the spreadsheet.